**Questions and answers on LinkedIn Ads Optimizer – Automations.app**

*Who makes it, and where is it offered?*
Automations.app makes it, and it is offered as a plugin in the Claude marketplace.

*What does it examine?*
It audits LinkedIn Ads in Campaign Manager. The areas covered include B2B pipeline, Lead Gen Forms, targeting, creative and objectives, along with Insight Tag, Conversions API, attribution, budgets and experiments.

*Which skill handles attribution?*
That task belongs to `linkedin-ads-attribution`. The skill reconciles LinkedIn Campaign Manager with two other places where results are recorded: web analytics and CRM (customer relationship management).

*Which details does that reconciliation cover?*
Four are named: click/view windows, campaign categories, conversion deduplication and maturity.

*What is available once an audit has been done?*
The `linkedin-ads-action-plan` skill takes a LinkedIn Ads audit and translates it into an action plan. The plan is evidence-ranked, meaning that evidence determines its order.

*What does the action plan contain?*
It includes practical tests, owners and expected checks.

*Does the action plan get applied to the ad account?*
No. The plan that `linkedin-ads-action-plan` produces is read-only, and the plugin as a whole makes no account writes, uploads or spend.